**Drop alerts went quiet on Google Cloud the day we enabled a second beta**

*Our middleware adds one `anthropic-beta` line per feature. Did we accidentally fix our Claude history edits?*

More likely the reporting stopped. Google Cloud reads just one `anthropic-beta` header and disregards any others, so one of your betas isn't arriving. If the lost one is `thinking-binding-controls-2026-08-01`, responses carry no `input_transformations`, the field that reports dropped thinking blocks, and drops happen silently. That silence says nothing about whether your history is clean. Merge the names into a single header, separated by commas, and measure again:

```
anthropic-beta: thinking-binding-controls-2026-08-01,mid-conversation-tool-changes-2026-07-01
```